"Always ask," the connector permission level on Claude Enterprise custom roles that has members confirm each tool call, affects scheduled tasks. A scheduled task in the cloud may wait for approval or finish without the tools set to that level. Scheduled tasks on a member's computer do the same once Claude Desktop is up to date, with Claude Code routines as the exception.